Code written for Claude Haiku 4.5 or an older Haiku model may set sampling options in its Messages API requests. Those options do not carry into a request for Claude Haiku 5.5. While changing the model to `claude-haiku-5-5`, a developer searches the request-building code for three field names and deletes each one found: `top_k`, `top_p`, and `temperature`.